A developer at a recipe-planning startup has an eval for the Claude-powered meal suggester and wants to leave an agent improving it over lunch. The last attempt stalled because she interrupted every twenty minutes to ask what it was doing.

The `/claude-api hillclimb` workflow handles this with a plan sign-off. Hill-climbing means running a fixed eval, reading the failures, changing the codebase and running again. Before any file is touched, the agent presents a plan and waits for a clear yes. The plan has three pieces: a scope table of what will and won't change, a decision on who applies each round's change, and a short paragraph describing the approach. The agent produces it by default, without being asked. Having approved those three pieces, she can trust the loop to run without frequent check-ins.